The Evernote MCP server lets AI tools read, write and edit real notes in a connected Evernote account. According to the Evernote plugin's listing in the Claude marketplace, it can fetch a note's full content along with its tags and attachments. It can also create new notes in the right notebook, update the titles and bodies of existing notes, and restore anything that ends up in the trash.